**MCP connector or MCP tunnels: does either one qualify for ZDR?**

*If `mcp_servers` is out, can I get zero data retention by going through a tunnel instead?*

Switching doesn't help. Both MCP features of the Claude API are ineligible for HIPAA readiness and for zero data retention (ZDR), whether Legacy or the beta Enterprise Frontier Safeguards version.

The MCP connector, used by calling `/v1/messages` with `mcp_servers`, retains data according to standard policy. MCP tunnels (`/v1/tunnels`) is a research preview. For its data-flow boundary and subprocessor details, read the Security model part of the MCP tunnels on Claude Platform page. With either feature, the data it handles falls outside a ZDR arrangement, and you shouldn't rely on the API to block the request.